**Q&A: The Airfield Directory plugin in the Claude marketplace**

**Q: I fly small planes on weekends and saw something called Airfield Directory for Claude. What is it, exactly?**

Airfield Directory is a plugin listed in the Claude marketplace, and it is aimed at general aviation (GA) pilots. Its tagline reads "Airfield Reports, fees and aviation data for GA Pilots," which sums up the three kinds of material it supplies: reports about airfields, the fees charged at them, and aviation data. The listing also calls the plugin "Your AI co-pilot for flight planning." That phrase is the listing's own description of its purpose, and flight planning is the use it names. The page offers an "Add to Claude" link for adding the plugin.

**Q: Airfield Directory only finds an airfield if I type its ICAO code, right?**

No. According to its Claude marketplace listing, Airfield Directory accepts three kinds of search term: an ICAO code (an airfield's identifier code), the airfield's name, or a city. A pilot who remembers only the town near a field can therefore search by city, and one who knows the field's name can use that. The listing puts the searchable collection at "40,000+ airfields worldwide," so coverage is described as global and above forty thousand entries. Geo searches, meaning searches by geographic location, are listed as a further capability alongside lookup by code, name or city.

**Q: I've been flying for years and care most about conditions on arrival. Am I right that Airfield Directory gives weather per runway as well as the raw reports?**

Yes, for crosswind. The Airfield Directory plugin's listing in the Claude marketplace says it provides live METAR/TAF weather, METAR and TAF being aviation weather observation and forecast reports. On top of those reports it offers runway-specific crosswind analysis, so the crosswind is worked out for a particular runway. It also offers hazard decoding of the weather. Separately from the METAR and TAF data, the listing says users can view live airfield webcams, which give a picture of the field. The plugin's tool list includes `airfield_weather_get` and `airfield_webcam_image`.

**Q: Before I pick between two fields for a stop, I'd love to know what landing will cost me and what the place is really like. Can Airfield Directory help with that sort of thing?**

It covers both, going by its Claude marketplace listing. For cost, Airfield Directory lets pilots compare landing fees and fuel prices, and the listing names Aerops as where those figures come from. For what a field is like, the plugin offers community pilot reports, which the listing says carry insider tips on three subjects: transport, facilities and local quirks. The two kinds of information have different origins. Fee and fuel price comparisons draw on Aerops, while the tips come from pilots in the community who wrote the reports.

**Q: Route planning filters in Airfield Directory?**

The listing in the Claude marketplace names four filters for planning routes across regions: IFR capability, fuel type, runway length and community ratings. IFR stands for instrument flight rules. Airfield Directory's listing calls this "smart filtering." As an example of what those criteria allow, a pilot planning a trip through several regions could narrow candidate airfields to those that have the fuel type the aircraft uses and a long enough runway, and could filter further by IFR capability or by how the community has rated each field.

**Q: I'm new to plugins, and I assume I'll need to sign up and pay a subscription before Airfield Directory works. Is that so?**

According to its listing in the Claude marketplace, no. The Airfield Directory description ends with the words "Free, public, no account needed." That line makes three claims: the plugin costs nothing, it is public, and using it does not require an account. These terms are the listing's own statement about Airfield Directory, the plugin that supplies airfield reports, fees and aviation data for general aviation pilots. The statement follows the listing's description of search, weather, fee comparison, pilot reports, webcams and route planning.

**Q: I count six tools in the Airfield Directory plugin. Is that the full list, and what are the exact names?**

Six is the number shown on the Airfield Directory listing in the Claude marketplace. A tool here is a named function that the plugin exposes. The names, in the order listed, are:

```
taxonomy_list
airfield_search
airfield_list_by_h3
airfield_get
airfield_weather_get
airfield_webcam_image
```

Five of the six begin with the prefix `airfield_`, and `taxonomy_list` is the one exception. All are written in lowercase with underscores. The listing shows these names under a "Tools" heading, below its description of features such as airfield search, live weather and webcams.